Back from a long weekend, a mobile developer cannot recall which bug he was chasing with Claude. He has months of old chats and would like Claude to draw on them, but he assumes any recall feature would start from empty.

Memory in the Claude app can begin from what already exists. He enables the feature in Settings and, at initial set-up, lets Claude generate memory from his past chats. To see it working, Anthropic suggests asking a question like "what were we working on last week?" The answer shows what Claude remembers across his existing chats and connected tools. Memory began rolling out to Team and Enterprise plans on September 11, 2025, and its rollout to Pro and Max plans was announced on October 23, 2025.